To see why a Claude API user profile is limited, since when, and until when, retrieve it and read each open action's `reason`, `opened_at` and `expires_at` (a time or `null`). An action also has an `id` and a `type`, either `restriction` or `ban`. They appear in `enforcement_actions`, provided the request doesn't send `user-profiles-2026-09-04` or an older user profiles beta. An action named by `user_profile.enforcement_action_resolved`, an organization webhooks beta event that Anthropic doesn't send because delivery isn't live, is no longer listed.